vLLM and Hyperloom are two tools named in the Claude marketplace listing for AMD Skills, the plugin that bundles AMD's verified Agent Skills. Each has its own role there. vLLM is what the plugin uses to serve large language models (LLMs) on AMD Instinct GPUs, while Hyperloom is what it uses to optimize inference throughput.